# Managing Workload Identity Federation through the Claude Admin API

Workload Identity Federation (WIF) on Claude Platform lets a workload exchange an identity token for a short-lived access token. Its configuration is made of three kinds of resources: service accounts, federation issuers and federation rules. The Admin API can create and manage all three programmatically, at endpoints that sit under the `/v1/organizations` path prefix alongside the rest of the Admin API. Teams use these endpoints in place of the Claude Console when they want federation settings stored as infrastructure as code, provisioned by a CI pipeline, or repeated across several organizations.

## The credential

Each request to these endpoints carries an OAuth bearer token with the `org:admin` scope. Only users and service accounts that hold the admin role receive that scope from Anthropic. Its reach is the entire organization, and the WIF endpoints disregard any workspace binding.

## Two routes to a token

The way a token is obtained decides what it may do. A token from your own login acts as a user. A federated token acts as a service account, and some WIF management operations are not available to it.

The federated route suits CI and automation, and it has one manual prerequisite. The organization needs a federation rule with `oauth_scope: org:admin` whose target is a service account with an `organization_role` of `admin`. A person has to create that rule in the Claude Console, since handing organization-admin access to a workload is meant to be a deliberate human act that automation cannot perform for itself. The step happens once per organization. After it, the trusted workload can manage federation issuers and every workspace-scoped federation rule through the Admin API.